Some Claude models lack adaptive thinking, the mode in which Claude thinks when a request calls for it and `output_config.effort` sets the depth. Developers who want thinking from such a model through the Claude API, for example Claude Haiku 4.5 or the deprecated Claude Opus 4.5, give it a fixed budget instead. In the Python SDK, pass this argument to `client.messages.create`:

```python
thinking={"type": "enabled", "budget_tokens": 10000}
```

This is extended thinking, the only thinking mode those two models have.